**I'm a Claude Console admin stuck on hotel Wi-Fi, blocked by our IP allowlist. We did tick the box that lets admins reach the settings from any address. Now what?**

You can let yourself back in. Open the Claude Console and click **Open IP allowlist**, or go directly to platform.claude.com/settings/security. Click **Add it** to put your current address on the list, or switch the allowlist off. Then click **Save** and confirm. Allow up to 15 minutes for access to return.

Claude Enterprise offers the same route to owners and primary owners only: open Claude in a browser and click **Open IP allowlist**, or use the **Organization and access** page in claude.ai. Both routes depend on that checkbox being selected. IP allowlisting is in beta, so settings can change.